A construction-software company has a site-report product on Claude Managed Agents and a separate foreman chat built directly on the Messages API. A new hire, asked to cut the chat's resent history, assumes that the "threads" from the first product are the tool for the job.

The shared word hides two different features. Session threads are part of Claude Managed Agents. Message threads are part of the Messages API, and they are what the foreman chat needs: the server keeps the conversation for a short time, and later requests send only new messages. They are in beta and are controlled by the `thread` parameter. The first request sets `"thread": {"type": "create"}`, later ones set `"thread": {"type": "continue", "previous_message_id": "<previous id>"}`, and all of them carry the `message-threads-2026-08-12` beta header.